# Claims versus evidence in `modernize-verify`

The `modernize-verify` command of the code-modernization plugin for Claude Code separates what someone has written down from what a file proves. It runs after `transform`, `uplift` or `reimagine`, preferably in a fresh session, since the build's leftovers are only a claim until they are re-run. The verdict comes from a script applying fixed rules that appear in its output, not from Claude's judgment. The table compares what counts with what does not; `$system` is the system's name.

| Topic | Does not count | Counts |
|---|---|---|
| Number of tests | A count typed into `test-runs.json`, which Claude is told never to do | Result files or raw logs the script parses itself |
| A business rule such as `RULE-017` | A mention only in the notes ("claimed"), or only in a skipped, pending or failing test ("named, not run") | The id in a passing test's name or class name, or on an unskipped, non-pending line of a test file whose class passed |
| Canary | A `Canary:` line in the notes | XML or a raw log in `analysis/$system/equivalence/canary/<module>/` |
| Uplift baseline in `BASELINE.md` | A table typed by hand or a file of bare counts, which gives PARTLY PROVEN at best | JUnit or `.trx` XML, a per-test JSON map, or a runner log with a summary line |

The canary is a copy of the module in a scratch folder outside `modernized/` and `analysis/`, with one significant line broken, such as a comparison or a rounding mode. The tests covering that line are run, and their failures are compared with those of the clean run.

Baseline evidence must be kept in `analysis/$system/baseline/` or named on a `BASELINE.md` line that starts with `Recorded:` or `Machine-readable:`.